**`brew cleanup` for Claude Code installed with Homebrew**

`brew cleanup` reclaims disk space on machines where Claude Code was installed through Homebrew:

```bash
brew cleanup
```

It is needed because Homebrew keeps old versions on disk after upgrades such as `brew upgrade claude-code` or `brew upgrade claude-code@latest`. Run it periodically to recover the space those earlier Claude Code versions occupy.